An unselectable **Enterprise Frontier Safeguards** card in the Claude Console has a short troubleshooting path on Claude Models on Google Cloud (Anthropic managed), where the feature is in beta. Check that your bucket passed **Test setup**, and if it passed, contact your Anthropic account team. One more rule applies to an organization with a Legacy Zero Data Retention (ZDR) arrangement: if the card can't be selected while creating the workspace, don't create the workspace.